**Before I approve a new dependency: does the Ruby library for the Claude API come with type definitions? I also assume it sits on a third-party HTTP client. What handles its connections?**

That assumption is off for the transport. The Anthropic Ruby SDK sends its HTTP traffic through `net/http`, which belongs to Ruby's standard library. Pooling of connections is handled by a gem, `connection_pool`.

On typing, the SDK includes comprehensive types and docstrings in three formats: YARD, RBS, and RBI. So for your dependency review, the summary is `net/http` for transport, `connection_pool` for connection pooling, and type information in YARD, RBS, and RBI shipped with the library itself.